**Where SCIM provisioning is configured**

SCIM provisioning, which lets an identity provider push users and groups into Claude for Government, is set up entirely from the tenant's Identity and access page. Anthropic does not need to take any action. One prerequisite applies: the tenant must have at least one verified email domain before a tenant administrator can generate the SCIM token that the provider authenticates with.